An indie studio that makes browser puzzles wants an assistant to triage bug reports. A given run needs the code repository, an exported crash log, notes retained from earlier runs, and credentials for an outside tracker. The developer is unsure where each of these is supposed to go.

A session in Claude Managed Agents, the stateful interaction with an agent, carries three kinds of things. Resources are files, repos and memory stores, and they are attached at startup, which covers the repository, the log and the retained notes. Vault IDs are references to MCP credentials, which fits the tracker if it is reached through an MCP server. The conversation is the event stream flowing in and out, holding the studio's messages and the agent's activity. The MCP servers themselves are defined on the agent, while the credential references travel with the session.